**Proposal to the budget owner: pay for fast mode on the code-generation feature**

**Request.** Approve premium pricing for fast mode on the feature that uses Claude Mythos 5.2 to write long code files. The autocomplete feature is excluded.

**What the money buys.** Fast mode is a Claude Platform setting that we opt into. It runs the model we already use under a faster inference configuration and delivers up to 2.5x the output tokens per second of standard speed. Intelligence and capabilities do not change, so we are paying for pace alone. The 2.5x figure is an upper bound.

**Why only one feature.** The improvement is in output tokens per second, the rate at which text is generated. Time to first token, the wait before anything appears, does not benefit. Code generation streams long replies into the editor, and streaming is where the gain is most visible. Autocomplete complaints concern the initial wait, which fast mode would leave as it is.

**Lead time.** We do not have to request access. Claude Mythos 5.2, like Claude Fable 5.2 and Claude Opus 5.5, has a default fast mode rate limit in the Start, Build and Scale usage tiers, and we are in Build. An organization in the Evaluation tier would have to move to one of those three first.

**Operational risk.** Fast mode traffic is counted against a dedicated rate limit, apart from our standard limits. Going over it yields a `429` error with a `retry-after` header stating when capacity is available. Our figures are on the Rate limits page in the Claude Console.